`review_expiry_days`, the Terraform variable for review file lifetime in a Claude Enterprise Frontier Safeguards (EFS) Amazon S3 bucket, also governs noncurrent versions. After a review file expires, is replaced or is deleted, it remains as a noncurrent version for that same number of days again, which lets you read a case's earlier versions. Summaries are the exception, with noncurrent versions kept for at most 3 days. Removing a review file immediately requires deleting all of its versions.